**I assumed an MCP server just pushes a message to my client whenever its set of resources grows or shrinks. I'm on the 2026-07-28 spec and nothing shows up. Why?**

Your client has to ask for it first. The message you are waiting for is `notifications/resources/list_changed` (schema type `ResourceListChangedNotification`), which a Model Context Protocol server uses to tell the client that the list of resources it can read from has changed. Under the 2026-07-28 specification it is delivered only on a `subscriptions/listen` stream, and only if the client requested it with the `resourcesListChanged` filter field.

Check that your client opened such a stream and included that field. Keep in mind as well that this notification is optional for the server.